A developer at a pet-boarding company writes step-by-step notes for a teammate who will register their server-backed booking site for login with Claude accounts. Her draft ends with "click Create", copied from notes she made for a serverless desktop tool.

That ending is wrong for this site. When you create an OAuth app for signing in with Claude (beta) in the Claude Console, the final clicks depend on the client type. The desktop tool was a public client, which sends no credential, and its form finishes with **Create**.

The booking site has a back end, so it is a confidential client. The teammate clicks **Continue** and then **Skip for now**. The credential comes afterward: once the app exists, he opens its **Client authentication** tab and sets up either a client secret or a signed JWT.